A 20% efficiency gain across all operations was the target of an enterprise-wide AI program at the manager of Norway's sovereign wealth fund. To pursue it, the organization worked with two partners, Anthropic and AWS, and rolled Claude out to the whole organization. Claude for Enterprise is paired with custom API integrations, covering tasks from administration through to investment analysis. Anthropic's financial services guide to building autonomous AI agents describes this program at Norwegian Bank Investment Management (NBIM).